**Q: I thought Anthropic's automatic tool loop helper was a Python and TypeScript thing. Our backend is Go with some PHP. Are we out of luck?**

You're covered on both. The helper is called the tool runner, a beta feature that runs your tools when Claude calls them and manages the conversation for you. It ships in seven Anthropic SDKs: Python, TypeScript, C#, Go, Java, PHP and Ruby. Your Go services can use it through the Go SDK, and your PHP code through the PHP SDK. Tools are defined with each SDK's own helpers and then passed to the tool runner.